**Comparison: What `review-pr-ci` Analyzes and How It Reports**

The `review-pr-ci` slash command in Anthropic's anthropics/claude-cookbooks repository reviews pull requests in CI/automated environments. It defines one list of topics for analysis and a different list for the posted review.

| Analysis by the code-reviewer agent | Subsections of "Detailed Review" |
|---|---|
| Code quality and best practices | Code Quality |
| Potential bugs or issues | Security |
| Security concerns | Suggestions |
| Performance considerations | Positive Notes |
| Documentation and comments | |

The columns are separate lists, and the rows are not pairings.

The left column describes a subagent's job. Claude is told to call the Task tool with `subagent_type: "code-reviewer"` and hand over the diff and the changed files. Task appears among the command's frontmatter `allowed-tools`, alongside Read, Glob, Grep, `Bash(gh pr diff:*)`, `Bash(gh pr view:*)`, `Bash(gh pr review:*)`, `Bash(git diff:*)` and `Bash(git log:*)`.

The right column describes part of the review body that gets posted to GitHub. Code quality and security appear in both lists. Suggestions is for optional improvements that aren't blocking, and Positive Notes is for what was done well, with the template adding "be specific". Bugs, performance and documentation have no subsection of their own in "Detailed Review".

The command's guidelines govern where material goes. Detailed analysis belongs in the collapsed "Detailed Review" section to reduce noise, while the summary and actionable feedback are to stay visible. Items of actionable feedback use checkboxes so that the pull request's authors can track what they've addressed.